Telling apart several causes of the same HTTP status is the first job when a request to the beta Claude Tag API fails. Developers who use an SDK or the `ant` CLI should start by updating to the newest release. The failure itself arrives in the usual Claude API error format. Some responses include a code that names the cause, and others leave only the status to go by. The code, when present, sits at `error.details.error_code`. The API serves Claude Enterprise organizations only.